The NIH/FDA protocol template in the clinical-trial-protocol skill, in Anthropic's anthropics/healthcare repository, places a requirement about women and minorities in Section 5.1, Inclusion Criteria. It states: "Women and members of minority groups must be included in accordance with the NIH Policy on Inclusion of Women and Minorities as Participants In Research Involving Human Subjects." NIH is the National Institutes of Health.